**Q: Our team is on GitLab. Which GitLab tokens does Claude Code redact, and is the `glab` config protected?**

Claude Code 2.1.232 added secret redaction for nine GitLab token families, identified by these prefixes: `glrt-`, `gloas-`, `glptt-`, `glagent-`, `glimt-`, `glsoat-`, `glcbt-`, `glft-` and `glffct-`. It also added full redaction of routable `glpat-` and `gldt-` tokens.

On the second point, yes. In that release the config store of the `glab` CLI received the same sandbox protection and credential-path protection that `gh` has, so Claude Code guards both command-line tools' config stores alike.